**Q: Under Claude Code's HIPAA settings example, I gather registry tokens should live in environment variables and not in `~/.yarnrc.yml`. Is that the advice?**

Yes. Yarn and Bun configuration files such as `~/.yarnrc.yml` and `~/.bunfig.toml` stay readable to sandboxed commands, because those tools can't start without them. Registry tokens belong in the token variables instead.

The example hides `~/.npmrc` and the npm, Yarn, Corepack and Bun token variables from sandboxed commands. An install that needs a private registry token therefore fails inside the sandbox. Yarn 1.x reads `~/.npmrc` on every run, so in the sandbox it fails whenever that file exists.